A developer working with Model Context Protocol (MCP) tool results can read a specification, an extension, and a host's documentation and get conflicting guidance about result handling. Format and audience are also mixed together in four places in the result contract: `content`, `structuredContent`, `outputSchema`, and audience annotations. The MCP Core Primitives Working Group treats these issues as one in-scope problem and calls it tool result shape.